A museum educator tested the saved approach she built in Claude for gallery tour scripts. Claude clearly used it, yet she still trimmed the opening paragraph and loosened the stiff wording before printing.

Her saved approach is a Claude Skill, packaged instructions that Claude applies when a task matches. To judge its output, she places the result next to the example she pasted into the skill and compares two things: structure (are the parts the same?) and register (does it sound the same?). Anything she would still fix by hand points to a line worth sharpening in the skill itself. For her, that means tightening the skill's instructions about opening length and a conversational voice, then testing again in a new conversation.

Skills run on Free, Pro, Max, Ultra, Team and Enterprise plans, with Code execution and file creation turned on.